**"Add from Google Drive" as a picture of MCP resources**

The "Add from Google Drive" feature in Claude's web interface demonstrates the app-controlled pattern of resources in the Model Context Protocol (MCP). The application fetches a list of available documents and displays them in the user interface. It then injects the content of the selected document into the chat context. Resources are the MCP server primitive in which application code decides when to fetch data and how to use it.